Power, price or no preference at all: the stated need decides which Claude model a Go program calls through the Claude API. A wish for the most powerful model, or for Fable by name, leads to `"claude-fable-5-2"`. A wish for a cheaper tier leads to the current generation's `"claude-sonnet-5-6"` or `"claude-haiku-5-5"`. When neither comes up, the recommended default applies, which is Claude Opus 5.6, written in the Go SDK's request parameters like this:

```go
Model: "claude-opus-5-6",
```